Claude can say something to the user and request a tool within the same streamed Messages API message. When `claude-opus-5` was asked about San Francisco's weather, it first wrote a short lead-in sentence, interrupted once by a `ping` event, and then called `get_weather`. One delta from each part shows the difference:

```sse
data: {"type":"content_block_delta","index":0,"delta":{"type":"text_delta","text":"Okay"}}
data: {"type":"content_block_delta","index":1,"delta":{"type":"input_json_delta","partial_json":"{\"location\":"}}
```

The parts are separate content blocks, a `text` block and a `tool_use` block, and a client routes events to the right one by their `index`.